Marisol is the only accountant at a small furniture importer, and on the last day of each month she faces the same pile: costs that have to be booked before any bill arrives, assets losing value, and an auditor who will later ask where each number came from. She wants help drafting those entries properly.

The journal-entry skill in Anthropic's finance plugin, published in the GitHub repository anthropics/knowledge-work-plugins, is built for this work. It prepares journal entries with proper debits, credits, supporting detail and review documentation. It is meant for booking month-end accruals (accounts payable, payroll, prepaid), recording depreciation or amortization, posting revenue recognition or deferred revenue adjustments, and documenting an entry for audit review. Marisol can install the plugin with:

```bash
claude plugin marketplace add anthropics/knowledge-work-plugins
claude plugin install finance@knowledge-work-plugins
```

Qualified financial professionals should review every entry before it is posted.